Anthropic's `browser-use-demo` quickstart, in the `claude-quickstarts` repository, describes itself as a deliberately minimal, containerized reference focused on browser-only (DOM) automation in Docker. Its README sends readers who want production-readiness patterns to a different project, the Computer Use Best Practices quickstart. That quickstart runs a full GUI agent natively on macOS, combining screenshot-and-click control with a Playwright browser tool. It pairs with Anthropic's computer-use best-practices guide at https://claude.com/blog/best-practices-for-computer-and-browser-use-with-claude.